Anthropic's newer tokenizer, the component that splits text into the tokens a model counts, is used by Claude 4.7 and later models and by Claude Mythos Preview. It contributes to the improved performance those models show on a wide range of tasks. It also yields approximately 30% more tokens for the same text than the previous tokenizer, which Claude Sonnet 4.6 and earlier models use. That 30% is an approximation, because the exact increase depends on the content and the shape of the workload.